The statistical-analysis skill in Anthropic's Data Analyst plugin offers four straightforward forecasting methods, aimed at business analysts and not data scientists. A naive forecast sets tomorrow equal to today and serves as a baseline. A seasonal naive forecast sets tomorrow equal to the same day last week or last year. A linear trend fits a line to historical data and is only for clearly linear trends. A moving average forecast takes the trailing average as the forecast.